# RIA Sign: Electronic Signatures Over WhatsApp

RIA Sign is a plugin in the Claude marketplace, described there as "Electronic document signing via WhatsApp." A person who adds it to Claude can send documents out for electronic signature and then track them without leaving Claude.

## The signer's side

The people who must sign receive the request on WhatsApp. They complete it in one of two places: inside a native WhatsApp Flow, or on a mobile web page. Neither route asks them to install an app, and neither requires them to have an account.

## The legal basis

RIA Sign's marketplace listing states that its signatures follow Brazilian law, and it names two legal instruments, Lei 14.063/2020 and MP 2.200-2/2001. The listing also names the signature levels on offer, which are simple and advanced.

## The record of a completed document

Once a document is completed, RIA Sign gives it a certificate page. That page carries four elements:

1. an audit trail,
2. an RFC 3161 timestamp,
3. a server signature, and
4. a public verification link.

The work is therefore divided between two places. Sending and tracking happen in Claude, where the sender uses the plugin, while signing happens in WhatsApp or on a mobile web page, where the signer responds to the request. The certificate page belongs to the end of the process, because it is attached to completed documents.